The Zoom Video SDK for Web supports its features on different minimum browser versions, according to the Zoom plugin's video-sdk/web skill. Video and audio work on Chrome 80+, Firefox 75+, Safari 14+ and Edge 80+. Screen share works on Chrome 80+, Firefox 75+, Safari 15+ and Edge 80+, and screen sharing in Safari requires macOS 15+. Virtual background works on Chrome 80+, Firefox 90+ and Edge 80+, but Safari does not support it.